Margins, talent, and regulation are three areas where financial services executives face pressure, and those executives are turning to AI technology for answers that come faster and are better. This account of AI's rapid transformation of financial services is Anthropic's, and it appears in the foreword of the company's guide titled "Claude for the financial industry."